A bootcamp student cloned her class project into a folder on her Windows drive, which she reaches from WSL under `/mnt/c/`. She runs Claude Code in WSL, and its file searches are sluggish and miss some matches.

The project's location is a likely factor. Under WSL, `/mnt/c/` is the Windows filesystem and `/home/` is the Linux filesystem. Working across the two brings disk read performance penalties, which may cause Claude Code to return fewer search matches than expected.

If she can, the student should move the project to the Linux filesystem, somewhere under `/home/`, rather than leaving it under `/mnt/c/`. When moving it is not possible, she can narrow her searches to specific directories or file types, or consider running Claude Code natively on Windows.